**Saved in advance or defined on the spot**

Some helpers in a Claude Managed Agents (beta) session exist before the session starts, because a developer created and listed them. Others are defined only at the moment work is handed out. The first sort is called a predefined agent and the second an inline agent, and every subagent or workflow agent is one or the other. Choosing direct delegation (`subagents`) or dynamic workflows (`workflows`) does not narrow the options, since both settings of the `multiagent` block support both sorts. On Amazon Bedrock, that block takes only the `coordinator` type.